The `rescheduling` status appears on a Claude Managed Agents session after a retryable error has occurred. It says that the session is being scheduled, or scheduled again, and is ready for the orchestration system to pick it up. In the lifecycle `rescheduling -> running <-> idle -> terminated`, the step after it is `running`, where the agent is actively doing work. It differs from `terminated`, which is irreversible and follows completion or an unrecoverable error.